Priyanka, a security researcher, indexed a fuzzing library in fixed-size pieces, and her searches miss pieces that make little sense without the rest of their file. She has begun labelling them by hand. Contextual Embeddings, shown in the Claude Cookbook guide "Enhancing RAG with Contextual Retrieval" (September 13, 2024), automates that labelling. Claude receives the whole file plus one chunk and writes a situating context, a short description of what the chunk contains and where it fits.

The guide's sample run produced a 76-token description that began: "This chunk contains the module documentation and initial struct definition for a differential fuzzing executor." It went on to say that the `DiffExecutor` struct wraps two executors, primary and secondary, which run sequentially on the same input. Priyanka would generate one such description per chunk and prepend it to the chunk before embedding.